**Which Claude model responds quickest?**

Prompt length, output length, and thinking effort all shape how long a given request takes, so a model's latency label is only part of the picture. Among the labels themselves, the order is clear. Moderate describes Claude Fable 5.2 and Claude Opus 5.6, and Fast describes Claude Sonnet 5.6. The top position in the current lineup, Fastest, belongs to Claude Haiku 5.5, which is built for latency-sensitive tasks such as routing.